A support-team developer wants coworkers to tag a bot in a chat channel and get Claude's answer back in the thread. Sketching the server, she asks how many inbound routes it needs and which one brings the answer text.

The Slack × Claude Managed Agents bridge in `managed-agents/slack` of Anthropic's claude-quickstarts repository uses two webhooks into one server. Slack calls `/slack/events` when someone @mentions the bot, and that payload carries `channel`, `ts`, `thread_ts`, `user` and `text`. Anthropic calls `/managed-agents/webhook` when the agent's session goes idle, and that payload carries only the session ID.

Neither request contains the agent's output. Both are signals with IDs, so she builds two routes and plans for the bridge to fetch the answer itself after the second one fires.